**My spreadsheet has input, output and cache tokens per model for our Claude API app. What cost can that view still miss?**

Two things, and neither appears in a token count. The first is price modifiers: a request that sets `speed`, `inference_geo` or another parameter billed at a premium costs more than the standard rate for its tokens. Search the code that builds your requests for those settings. The second is refusals, meaning responses that end with `stop_reason: "refusal"`. Some of them are billed, so if they form a meaningful share of responses, give them their own line item. A cost profile built from the request code should include both checks. Take the premium rates from Anthropic's Pricing page.